A need for 1M tokens of context or 128K tokens of synchronous Messages API output does not decide among Claude Haiku 5.5, Claude Sonnet 5.6, Claude Opus 5.6, and Claude Fable 5.2, since each provides both. Base price per million tokens (input / output) does separate them. It starts from $0.10 / $0.50 for Haiku 5.5, rises to $2 / $10 for Sonnet 5.6 and $4 / $20 for Opus 5.6, and peaks at $8 / $40 for Claude Fable 5.2.